**The chained Helm command that reruns MCP tunnel setup**

The prepared Helm command reruns setup for a Claude Enterprise MCP tunnel, then reports the rollout status and lists the gateway pods. Fill in your recorded chart version and digest, and run it right after removing the stored domain during a domain or ID correction with a setup-issued server certificate:

```bash
helm upgrade mcp-tunnel \
  oci://us-docker.pkg.dev/anthropic-public-registry/charts/tunnel:<chart-version>@<chart-digest> \
  -n mcp-tunnel \
  -f values.yaml --set setup.force=true &&
  kubectl -n mcp-tunnel rollout status deployment/mcp-tunnel &&
  kubectl -n mcp-tunnel get pods -l app.kubernetes.io/component=gateway
```

An install under another name uses that name for `mcp-tunnel`. Argo CD users start a full sync with no `setup.force` instead. Research preview tunnels require release 3.0.0 or later.